Two separate monitoring setups live inside a museum audio-guide backend written in C#, one for the visitor app and one for staff tools. Its developer notices that every Claude API call appears in both and wants to point the client at just one.

The Anthropic C# SDK has no option for giving a client an OpenTelemetry tracer provider, the object that collects spans (the timed records of each operation). Delivery is decided on the provider's side: the SDK's spans go to every tracer provider that adds the source `com.anthropic.sdk.csharp*` with `AddSource`. Both of the museum's providers had added it, which explains the duplicates. Keeping that line only in the provider that should receive the spans fixes it, and the client stays unchanged.

```csharp
using var tracerProvider = Sdk.CreateTracerProviderBuilder()
    .AddSource("com.anthropic.sdk.csharp*")
    .AddConsoleExporter()
    .Build();

AnthropicClient client = new();
```